**Q: Does Claude Mythos 5 need separate prompting advice from Claude Fable 5? Does reasoning behave differently between the two?**

One set of prompting and scaffolding patterns covers both, and Anthropic publishes it as a single guide for Claude Fable 5 and Claude Mythos 5. Scaffolding here means the harness, tools, and code around the model.

Thinking also works identically on the two models. Adaptive thinking is the only type offered. Thinking output comes back in summarized form only. Extended thinking budgets are not available on either one. If you were hoping that switching from Claude Fable 5 to Claude Mythos 5, or the other way, would restore a budget setting or unsummarized thinking, it will not.